# Choosing a Claude Code hook event and matcher for session activity

A Claude Code hook runs a handler at a lifecycle event, and its `matcher` narrows which occurrences count. Each event compares the matcher with a different piece of information, so start from what you want to react to.

**If you care how a session begins or ends:**

* Use `SessionStart` and match how it started: `startup`, `resume`, `clear`, `compact`, or `fork`.
* Use `SessionEnd` and match why it ended: `clear`, `resume`, `logout`, `prompt_input_exit`, or `other`.
* Use `Setup` to tell which CLI flag triggered setup: `init` or `maintenance`.

**If you care about compaction or interruptions:** `PreCompact` and `PostCompact` distinguish `manual` from `auto` triggers, and `Interrupt` filters by source, which is `user`, `session`, or `system`.

**If you want to react to notifications:** choose `Notification`, whose matcher is the notification type. Values include `permission_prompt`, `idle_prompt`, `auth_success`, `auth_storage_failure`, `elicitation_dialog`, `elicitation_url_dialog`, `elicitation_complete`, `elicitation_response`, `agent_needs_input`, `agent_completed`, `quota_auto_resume_fired`, `quota_auto_resume_stale`, `quota_auto_resume_disabled`, and `plugin_notification`.

**If you track configuration, instructions, or directories:**

* `ConfigChange` matches the configuration source: `user_settings`, `project_settings`, `local_settings`, `policy_settings`, or `skills`.
* `InstructionsLoaded` matches the load reason: `session_start`, `nested_traversal`, `path_glob_match`, `include`, or `compact`.
* `DirectoryAdded` matches how the directory was added: `slash_command` or `register_repo_root`.

Some words appear under more than one event with different meanings. `compact` is a start reason on `SessionStart` and a load reason on `InstructionsLoaded`, while the compaction events themselves take `manual` and `auto`.